**Self-test: beta requests to the Claude API from C#**

Answer each item for the Anthropic C# SDK, then compare with the key.

1. A feature is gated by an `anthropic-beta` header. Which property turns it on, which namespace does the parameter object come from, and which method sends it?
2. The same feature involves a tool. What type of array is assigned to `Tools`, and which other properties accompany it?
3. You paste Anthropic's sample code into a project whose `.csproj` was written by hand. What setting do you look for, and what do you do when it is missing?

**Key**

1. Set `Betas = ["<beta-flag>"]`, replacing the placeholder with the feature's flag. Context editing, for instance, uses `context-management-2025-06-27`. The object is the `MessageCreateParams` defined in `Anthropic.Models.Beta.Messages`, and it is sent with `client.Beta.Messages.Create(...)`, where `client` is an `AnthropicClient`.

2. An array of `BetaToolUnion`, set together with `Model`, `MaxTokens`, `Betas` and `Messages`:

   ```csharp
   var response = await client.Beta.Messages.Create(new MessageCreateParams
   {
       Model = "claude-opus-5-6",
       MaxTokens = 4096,
       Betas = ["<beta-flag>"],
       Messages = [ new BetaUserMessageParam { Content = "..." } ],
       Tools = new BetaToolUnion[] { new BetaSomeTool { ... } },
   });
   ```

   An answer that keeps `BetaSomeTool` in real code is wrong. That name marks the spot where the feature's actual beta tool class goes.

3. Look for `<ImplicitUsings>enable</ImplicitUsings>`. The samples assume this setting. Without it, add `using` lines for the `System` namespaces that the code needs, from among `System.Linq`, `System.Collections.Generic`, `System.Threading.Tasks` and `System.IO`. A project made with `dotnet new console` needs no such step, because that command enables implicit usings.